The `severity_id` attribute does not rank alerts in Anthropic's mapping of Compliance API Security posture activities to the Open Cybersecurity Schema Framework (OCSF) 1.6.0. No activity field feeds it. Your pipeline sets it to `1`, meaning Informational, on all mapped events alike. An alert gets its priority elsewhere, in the detection rule that raises the alert.

```json
{ "severity_id": 1 }
```